**Raw response access and granular timeouts in Java**

Access to raw responses and fine-grained control over timeouts both reached Anthropic's Java client on March 5, 2025. Projects that upgraded for them also took on a refactored multipart form-data implementation, which was flagged as breaking. The version in question was 0.6.0 of the Anthropic Java SDK (anthropic-sdk-java), and 0.7.0 followed one day later.